The Google managed platform, in full Claude Models on Google Cloud (Google managed), makes fast mode available through the Messages API for Claude Fable 5.2, Claude Mythos 5.2 and Claude Opus 5.6. Fast mode is the faster inference configuration requested with `speed: "fast"`. Two gaps apply on this platform: Claude Opus 5.5 is not listed among its fast mode models, and Managed Agents is not listed as an API with fast mode. Google Cloud sets the fast mode prices on this platform.